**Q: A colleague mentioned something called Claude for Teachers. I'm new to AI tools. What is it, and who can get it?**

Claude for Teachers is a free offering from Anthropic for US K-12 educators and districts. It gives them access to premium Claude features, such as teaching skills and a connection to evidence-based curricula aligned to state standards. Anthropic offers it as two plans, both listed as free. One serves verified teachers across US school systems. The other is for schools and districts, whose leaders can bring Claude for Teachers into one workspace with enterprise-level features like role-based access controls and single sign-on (SSO). Extra usage limits apply, and Anthropic can change prices and plans at its discretion.